**Multi-shot summarization in the Claude Cookbook**

Multi-shot summarization, also called few-shot summarization, is a prompting technique shown in the Claude Cookbook guide "Summarization with Claude" (published August 7, 2024). The prompt keeps its ordinary request for a bullet-point summary and appends three examples, each pairing an original document with a finished summary of it. These pairs can help Claude understand what kind of summary is wanted, and they bring structure to the output. The guide implements the technique in Python as the function `basic_summarize_multishot`, which sends the prompt to `claude-sonnet-5-5` through the Messages API.